Marcus starts a long refactor in Claude Code and then keeps glancing back every couple of minutes to check whether it has finished. When he does walk away, the completed work sits unnoticed.

Claude Code can tell him instead. A Stop hook, a hook that a Claude Code user configures, can be set up to send a desktop notification when a long task completes. With it in place, Marcus starts the refactor, steps away, and is notified when it finishes. The Claude Code champion kit lists this as a technique worth sharing with a team, because others can reuse it: once his Stop hook works, Marcus can post a short note in the engineering channel and put the configuration in the thread for colleagues to copy.